To find out whether a proposed processing activity breaks a promise the company has already made to its users, each stated privacy commitment has to be checked against the activity. Anthropic's claude-for-legal repository gives Claude this job and points it to the `## Privacy policy commitments` heading of `~/.claude/plugins/config/claude-for-legal/privacy-legal/CLAUDE.md` as the list to work through. That comparison is Step 4, the privacy policy conflict check, of the use-case-triage skill in the privacy-legal plugin, which users run as `/privacy-legal:use-case-triage`.